**Why runbooks beat a best-practices article**

A team's own schemas, failure modes and recovery procedures show up in its incident reports and runbooks, while a generic "data engineering best practices" article lacks them. That difference explains why a data-pipeline skill drawn from the team's records performs better than one drawn from the article. The technique involved is synthesizing an Agent Skill: existing knowledge goes into an LLM, which is asked to write the skill, and the key is that the input belongs to the project.